**Got "Anthropic doesn't offer Human Review of data in your own storage" on save. Are my workspace settings half applied now?**

No, nothing was changed by that save. The same holds for the related error saying that Enterprise Frontier Safeguards (EFS, in beta) needs Anthropic Human Review off. Either can appear when you save a workspace in the Claude Console with a customer-owned bucket. Two conditions must be met to turn Anthropic Human Review off. Anthropic has to have approved your organization to do so, and your organization's policy can't be one that requires Anthropic Human Review.